# Questions and answers: renamed commands and features in Claude Code

**Are "slash commands" and "commands" two different features?**
No. They are one thing under two names. Claude Code removed "slash" from its product copy, so what older guides call slash commands are now called commands. Command names such as `/schedule` still begin with a slash.

**What happened to custom commands?**
Their current name is skills. A repository that keeps files in `.claude/commands/` can go on using them, because those files still work. The two renames are easy to confuse: "slash commands" became "commands", while "custom commands" became "skills".

**A colleague told me to run `/routines`. Is that still valid?**
Yes. `/routines` is an alias for `/schedule`. The feature that used to be called routines is now called cloud scheduled tasks.

**Which command goes with "extra usage"?**
Use `/usage-credits`. Extra usage is the former name of usage credits.

**Why do the old names keep appearing?**
Older docs, blog posts and community content still contain them. Besides the four terms above, the list includes headless mode, web session and the `Task` tool. Knowing the old words helps when reading such material, but a search of the Claude Code docs should use the current name. Someone reading a post about routines should search for "cloud scheduled tasks", and someone following a guide to custom commands should search for "skills". In the same way, "usage credits" is the term to enter in place of "extra usage".